**`BetaBrowserReadConsoleInput`**

`BetaBrowserReadConsoleInput` is the input type of `read_console`, the browser tool in the Claude beta Messages API that returns a tab's console output. It has a single field, `tab_id`, which is optional and may be a string or null. The field names the tab to act on. When it is omitted, the tool defaults to the active tab. In this example, `TAB_ID` stands for a real tab identifier:

```json
{
  "type": "tool_use",
  "id": "example_id_1",
  "input": { "tab_id": "TAB_ID" },
  "name": "read_console",
  "toolset_name": "browser"
}
```